A repeated read of Claude Academy enrollments through the Admin API can bring back records you already have. Some of them changed, and some did not: the `updated_at_gte` filter, used to read what changed since the last run, may include unchanged enrollments too. A Claude Enterprise integration pairs each result with its earlier copy through the identifier that survives changes, the enrollment's `id` (`ID` in Anthropic's C# and Go SDKs, `id()` in Java).